What does the rapid growth in frontier model capability mean for developers building on Claude, and where is that growth heading? Those two questions defined one session at Code w/ Claude 2026 San Francisco, the developer conference held by Anthropic. The session's description opened by asserting that frontier models are quickly becoming more capable, and its title was "The capability curve".